A homemade spend guard for Claude Managed Agents might read usage on a timer and send `user.interrupt` once the cost looks too high. The platform offers a check that sits closer to the spending, because it runs ahead of every model request. To use it, set a budget on the session instead of writing the polling loop. Mind the unit: amounts are in cents, and a value of "500" caps the session at $5.